Priya, a backend developer, comes back from lunch and sends Claude Code a follow-up request about a failing test. Everything worked all morning through her company's AWS setup, but now the reply begins with `AWS credentials expired or invalid` and ends with `API Error: 401 ...`.

This Claude Code error means her AWS session token expired or was rejected. It appears when Claude Platform on AWS or the Mantle endpoint returns a 401, because a 401 is how those two providers report an expired security token.

Priya needs a fresh credential. If `awsAuthRefresh` is set, she runs the command the message names, such as `aws sso login --profile myprofile`, in another terminal and completes the browser sign-in. Otherwise she refreshes the AWS credential herself. If the hint says credentials are managed by this environment, she retries or contacts her administrator instead.